**Frontmatter hooks and `settings.json` hooks for Claude Code subagents**

Subagent frontmatter and `settings.json` are the two places to configure hooks for Claude Code subagents, and they differ in reach. Hooks in a subagent's frontmatter, the YAML block at the top of its markdown file, run only while that subagent is active. Hooks in `settings.json` are session-wide and also fire inside subagents. A project-level subagent's frontmatter hooks additionally require that the folder containing the agent file be trusted.